On Amazon Bedrock, a developer is building a support bot for a web hosting company. Restoring a customer's site from backup takes minutes, and he wants the bot to keep answering meanwhile. His first choice of model is Claude Sonnet 5.6.

Async tools on the Messages API provide the behavior he wants: the application replies to the restore call with a `tool_result` marked `status: "running"` and sends the final result afterward. Amazon Bedrock offers async tools on ten models: Claude Fable 5.1, Claude Mythos 5.1, Claude Fable 5, Claude Mythos 5, Claude Opus 5.5, Claude Opus 5, Claude Opus 4.8, Claude Sonnet 5.5, Claude Sonnet 5 and Claude Haiku 5.5. Claude Sonnet 5.6 is missing from that list, as are Claude Fable 5.2, Claude Mythos 5.2 and Claude Opus 5.6, so Claude Sonnet 5.5 is a listed alternative. Amazon Bedrock (bedrock-runtime) has a separate list.